The backend of a bike-share operator is written in Python and already has Pydantic classes for its replies. Its maintainer wants Claude to fill one of them in and needs to know which SDK call accepts a class.

That call is `client.messages.parse` in the Anthropic Python SDK. It requests a structured output, meaning a response that follows a JSON schema sent with the request. The Pydantic `BaseModel` class goes in the `output_format` argument, next to `model`, `max_tokens`, and `messages`:

```python
from pydantic import BaseModel

client = Anthropic()


class Payload(BaseModel):
    message: str


class APIResponse(BaseModel):
    status: str
    data: Payload


response = client.messages.parse(
    model="claude-opus-5-6",
    max_tokens=1024,
    output_format=APIResponse,
    messages=[
        {
            "role": "user",
            "content": "Write an API response: dock 12 has no bikes left.",
        }
    ],
)

print(response.parsed_output)
```

Here `client` is created with `Anthropic()`, and the value given to `output_format` is the class `APIResponse` itself. The example uses `claude-opus-5-6` with `max_tokens=1024`.